The owner of a small online pottery shop keeps Claude open all day for product descriptions and wants to ask it, in the same place, how many people are finding the shop through unpaid search results. The Claude marketplace lists a plugin for this purpose, Windsor.ai for Organic Traffic. Its listing describes it as a way to "report on organic search and website traffic from Claude through Windsor.ai." Organic search means visits that come from unpaid search results. To install it, she opens the plugin's marketplace page at https://claude.com/marketplace/plugins/windsor-ai-for-organic-traffic and clicks the "Add to Claude" button, which opens in a new tab. The questions are asked in Claude, and Windsor.ai is the service through which the traffic data is reported.